"Received and reviewed" is the phrase used in minutes for a presentation given to the board, and a summary of the presentation's coverage goes with it. The content of that summary is taken from the slides and management presentation, so this applies when materials were provided. Claude gets the instruction from the drafting notes of board-minutes, one of the corporate-legal plugin's skills in Anthropic's claude-for-legal repository on GitHub.